**Commercial products and questions about deleting data**

Claude for Work and the Anthropic API are among the products that Anthropic calls commercial. Commercial products such as these are the stated scope of the Anthropic Privacy Center guidance on deleting data sent via Team and Enterprise plans. That guidance points to further reading for data sent via API, and it directs people on consumer plans such as Claude Free, Pro, Max or Ultra to different guidance.